One codebase serves a factory-maintenance assistant on `claude-sonnet-5-6` through both the Claude API and Microsoft Foundry. The team is writing shared logic for measuring edited conversations and asks which rules it can rely on.

A thinking block fails the prefix check when content before it changed after Claude produced it. For token counting on the Claude API, four behaviors are documented:

- It can return the 400 error "The block is bound to a different conversation."
- It accepts `prefix_mismatch_behavior` under the header `anthropic-beta: thinking-binding-controls-2026-08-01`.
- Dropped blocks are excluded from the count.
- No `input_transformations` array comes back.

Preserved thinking itself is supported on other platforms too, including Microsoft Foundry and Amazon Bedrock, but these counting rules are stated for the Claude API. Build on them in the Claude API path, and don't assume that they carry over to the Foundry path.